**Q: Python Agent SDK: how do I branch off an existing session, and where's the new ID?**

With the Claude Agent SDK for Python, set two fields on `ClaudeAgentOptions`: `resume` with the existing session's ID, and `fork_session=True`. Together they create a new session starting from a copy of the original's history. Read the fork's ID from `message.session_id` on the `ResultMessage`.

```python
from claude_agent_sdk import query, ClaudeAgentOptions, ResultMessage

async def fork(session_id):
    forked_id = None
    try:
        async for message in query(
            prompt="Instead of JWT, outline how OAuth2 would work for the auth module",
            options=ClaudeAgentOptions(
                resume=session_id,
                fork_session=True,
                max_turns=5,
            ),
        ):
            if isinstance(message, ResultMessage):
                forked_id = message.session_id
    except Exception as error:
        print(f"Session ended with an error: {error}")
    return forked_id
```

The returned ID differs from `session_id`. The `try` block is there because a single-shot `query()` raises after yielding an error result.